Linked organizations are Claude organizations that a company groups under one parent organization. Reading across them with the Claude Enterprise Plugins API takes a key that has `read:org_audit` or `read:compliance_org_data` and was created for all linked organizations. The organization being read must itself have access to the Plugins API. Keys with `read:plugins` or `write:plugins` do not cross that boundary; they read and write only the organization in which they were created.